**Q: I inherited a database table from the engineer who built our Claude integration. One column is full of values like `ocon_...` with no comments. Are these secrets? API keys?**

They're connection IDs from Claude Platform OAuth, which is in beta. A connection is the record of a link to your app, and its ID starts with `ocon_`. Each one stands for either a customer's connection, tying that customer's Claude organization to one of your user profiles, or a sign-in connection, tying a person's Claude account to your app.

The ID names the link; the access and refresh tokens returned for that connection are different values. Keep the column: the revocation endpoint at `https://auth.claude.com/v1/oauth/revoke` accepts such an ID as `connection_id`.